A contractor takes over a half-finished freight-quoting agent built on Claude Managed Agents. The handover note reads "move the carrier keys into TATs," and he has no idea which API call that abbreviation points to.

TATs stands for Tool/Tenant Access Tokens, the former internal name for what Managed Agents now calls vaults. A vault stores credentials that Anthropic manages and injects on the agent's behalf after a request leaves the sandbox, so they are never placed where the agent's code runs.

Translated into current terms, the note asks for three steps. He creates a vault with the SDK call `client.beta.vaults.create(...)`, adds each carrier key with `client.beta.vaults.credentials.create(...)`, and lists the vault in `vault_ids` when creating a session. An `environment_variable` credential suits carrier keys that a client sends verbatim in a header or body, though self-hosted sandboxes don't yet support that type.